**Three API keys, one matches our organization ID. Which do I pull now?**

*I called the Claude API from my laptop with each key found in our `limited` Managed Agents cloud sandbox and read `anthropic-organization-id`. One value equals the Organization ID of the org running our sessions. The other two differ, and we have no trusted organizations.*

Remove the two that differ, after moving their calls out of the sandbox. In Claude Managed Agents (beta), the key-removal step of the migration for `limited` sandboxes targets each API key that another organization owns.

The matching key belongs to the session's organization, the one that runs the session, so that step leaves it where it is. It comes out in a separate job, in which you move its remaining calls out and remove it, even from a vault.